**My understanding is that the Claude Code Base Action only talks to the Anthropic API directly, so a team that goes through a cloud provider can't use it. Is that so?**

That isn't the case. The Claude Code Base Action (`anthropics/claude-code-base-action`), which runs Claude Code in GitHub Actions workflows, has an input for each of three cloud providers, and all three use OIDC authentication:

- `use_bedrock` selects Amazon Bedrock.
- `use_vertex` selects Google Vertex AI.
- `use_foundry` selects Microsoft Foundry.

Each of these inputs is optional and defaults to `'false'`, so the action does not use a cloud provider unless you switch the matching input on. Direct Anthropic API authentication has its own separate input, `anthropic_api_key`.